A single SVG `<path>` draws the Claude logo in Anthropic's samples for the sign-in button and the Linked billing button of Claude Platform OAuth (beta, subject to change). Its fill is `#D97757`. The enclosing `<svg>` has a `viewBox` of `0 0 24 24`, a `width` and `height` of 20, and `aria-hidden="true"`. With the long `d` value cut to `...`, the logo reads:

```html
<svg xmlns="http://www.w3.org/2000/svg" viewBox="0 0 24 24" width="20" height="20" aria-hidden="true">
  <path fill="#D97757" d="..."/>
</svg>
```